**Installing the publisher on Linux or macOS without Homebrew**

A university lab administrator, Hana, looks after a mix of Linux workstations and Macs with different processors. Researchers want to list their Model Context Protocol (MCP) servers publicly, and she is tired of working out which download suits which machine.

The official tool for publishing to the MCP Registry (currently in preview) is `mcp-publisher`, and a single command installs its pre-built binary on macOS or Linux:

```bash
curl -L "https://github.com/modelcontextprotocol/registry/releases/latest/download/mcp-publisher_$(uname -s | tr '[:upper:]' '[:lower:]')_$(uname -m | sed 's/x86_64/amd64/;s/aarch64/arm64/').tar.gz" | tar xz mcp-publisher && sudo mv mcp-publisher /usr/local/bin/
```

The command lowercases the operating system name, rewrites `x86_64` as `amd64` and `aarch64` as `arm64`, and so picks the matching archive from the latest release. It then extracts `mcp-publisher` and moves it to `/usr/local/bin/` using `sudo`. Running `mcp-publisher --help` afterwards verifies the installation.